**Q: Thin research results in the product-legal feature risk assessment. What choices do I get?**

Four. When the configured legal research tool returns few or no results, the feature-risk-assessment skill in Anthropic's claude-for-legal repository tells Claude to state the result count and the tool, then ask how to proceed. The scripted opening is "The search returned [N] results from [tool]. Coverage appears thin for [regime / precedent]." The options that follow are:

1. Broaden the search query.
2. Try a different research tool.
3. Search the web. Those results are tagged `[web search — verify]` and should be checked against the issuing authority before anyone relies on them.
4. Flag as unverified and stop.

The message closes with "Which would you like?", which leaves the choice to the lawyer.